Irrigation valves in a commercial greenhouse open and close according to tool calls from Claude, whose output is supposed to match a schema that the developer defined. The controller's loop executes any tool call it finds in a response, without looking at why the response ended.

That loop needs a guard. The Claude Messages API has a rare `stop_reason` value, `schema_enforcement_failed`, meaning the output doesn't match your schema. Such a response is to be discarded, and its tool calls must not be run. A Python check placed ahead of the valve logic does it:

```python
def usable(response):
    # Discard the response and skip its tool calls on a schema mismatch
    return response.stop_reason != "schema_enforcement_failed"
```

The controller drops the entire response when `usable` returns `False`, including any tool call in it that looks plausible, so no valve moves on that output.